Two developers building a podcast transcript editor have an OAuth app and want studios to cover their own Claude costs. One of them starts writing the button that sends a studio off to approve, and the other asks whether the app itself is ready for that.

The feature they are building on is Linked billing, in beta on the Claude API, which bills requests to a customer's Claude organization. Before an app can link and bill a customer, it has to be set up with three things:

1. Client authentication for the app.
2. An operator service account, the identity of their own that the back end sends billed requests as.
3. A default workspace.

They check the app against all three items first. With those in place, along with a test customer and a test user to approve for it, they can move on to the approval flow.